The `ant apply` workflow (`ant` CLI 1.30.0 or later) has four steps for managing Claude API resources:

1. Describe each resource in a file.
2. Run `ant apply`.
3. Approve the plan that the command shows.
4. Commit `claude-lock.json`, the lockfile that it writes.

Later changes repeat the cycle. After you edit an agent's file and run the command again, the plan lists an update where the first run listed a create.